A support operations manager reads a batch of generated ticket summaries and cares about questions such as whether each one hangs together, stays on topic and gets the facts right. She asks whether an automated test can look at qualities like these and not only at similarity to a sample answer.

The summarization evaluation in Anthropic's claude-cookbooks repository has a script for this, `llm_eval.py`. It contains custom evaluation metrics that use language models to assess various aspects of generated text, such as coherence, relevance or factual accuracy. It is one of three custom evaluations in the suite, which runs on the Promptfoo evaluation tool. The other two, `bleu_eval.py` and `rouge_eval.py`, compare generated text with reference texts and reference summaries.